# How to Prepare a Scheduled Task to Finish Unattended

These steps apply to Claude Desktop on third-party (3P) when scheduled tasks, prompts saved with a schedule, run on the user's device. They don't cover a deployment that runs every session on a server and none on the device, since that server keeps and runs its own tasks.

1. **Keep the device available.** Open **Settings > Desktop app**. Turn on **Keep computer awake** so that the device doesn't sleep when idle while the app is open, and **Run on startup** so that the app opens at login. Leave a laptop's lid open, because closing it still causes sleep.

2. **Give connector tools a lasting approval.** Every run is a new session, so an approval for one run expires with that run. Choose **Allow for all scheduled runs** in the Claude tab or **Always allow** in the Code tab. If the administrator set a time limit, the choice reads something like **Allow for 7 days**. A tool that the administrator's `toolPolicy` sets to `"ask"` offers no lasting option, so every run in which Claude calls it waits for an answer.

3. **Approve built-in tools.** A lasting approval can cover a shell command, a file path, or a website, and it has no time limit. Sites on the private network fall under separate rules for the built-in browser.

4. **Handle file deletion in the Claude tab.** Choose the folder on the task itself. The deletion prompt then offers **Allow for 30 days**, or the number of days in the administrator's time limit, which covers the folder and its subfolders until the date shown. The option isn't offered when the task's permission mode is **Auto**.